**A colleague told me that Phoenix by HG Insights is only meant for salespeople. We're a strategy group, so should we skip it?**

Your colleague's description is too narrow. The Claude marketplace listing for Phoenix by HG Insights names three audiences: sales, marketing and strategy teams. According to that listing, Phoenix uses agent-based automation to answer complex business questions, and it helps those teams make data-driven decisions in three areas, which are target accounts, market sizing and competitive positioning. A strategy group is one of the audiences the listing names explicitly. These are the listing's own claims about the plugin, which it describes as "AI-powered B2B data intelligence & analytics."